**Device Control and Data Access on macOS 27.0 to 27.2**

**Device Control and Data Access** is the System Settings entry to look for on macOS 27.0 to 27.2 when granting the Accessibility permission for computer use in the Claude Code CLI. That permission lets Claude click, type, and scroll. Computer use also needs Screen Recording so Claude can see the screen. The feature is available on Pro, Max, and Ultra plans and is in public beta on Team and Enterprise.